The operations lead at a chain of physical therapy clinics has patient visits in one system, leads in another, ad spending in a third and payments in a fourth. Every report begins with reconciling numbers that disagree, and he wonders whether one product can pull them together and work with Claude.

CorralData, which has a connector in the Claude marketplace, describes itself there as a HIPAA-compliant AI analytics platform. According to that listing, it unifies 600+ data sources into a single source of truth. The kinds it names are EMRs (electronic medical record systems), CRMs (customer relationship management tools), ad platforms, POS (point-of-sale) systems and billing systems. Those categories match the four places his clinic's data is scattered. With the data in CorralData, the connector lets Claude query it and build dashboards from within a conversation.